The support team at a software company complains that Claude still can't look anything up in their issue tracker from Slack, even though Lucia, their admin, entered the token yesterday and can see it listed in the settings.

Lucia should open that connector's page in Claude Tag. A connector gives Claude its own credential for a tool, and its page lists each credential in the **Access from** table. If hers is marked **Not enabled**, the symptom is explained: the credential is stored, but no allow rule sends it yet, so Claude can't use it.

To let Claude reach the tracker's hosts with the credential, she clicks **Enable** beside it and confirms. She can check the **Used at** column on the same page to see where the credential applies. Connectors are managed in **Organization settings > Claude Tag**, under **Claude's access**.